# Design note: allow entries and deny entries under a managed lock in Claude Code

Claude Code treats the two sandbox domain lists differently once an organization locks the network allowlist.

**Allow entries can be confined to managed settings.** While `sandbox.network.allowManagedDomainsOnly` is `false`, its default, domains from other settings files can merge into the allowlist. An organization changes that in managed-settings.json:

```json
{
  "sandbox": {
    "network": {
      "allowManagedDomainsOnly": true,
      "allowedDomains": ["github.com", "*.npmjs.org"]
    }
  }
}
```

This fixes the allowlist at GitHub and npm, and any domains developers add are disregarded. Several related paths close as well. Claude Code ignores some repository settings, ignores auto mode's per-command allowed domains, and accepts a sandbox proxy port from managed settings only.

**Deny entries keep merging.** The `sandbox.network.deniedDomains` array blocks outbound traffic from sandboxed commands to the domains it names. Any settings file may contain it, and it has no default value:

```json
{
  "sandbox": {
    "network": {
      "deniedDomains": ["sensitive.cloud.example.com"]
    }
  }
}
```

Claude Code collects this list from every settings source the session loads, whether or not `allowManagedDomainsOnly` is set.

**A denial outranks an allowance.** When a host matches both lists, it stays blocked. Under the lock shown above, a developer who puts `github.com` in `deniedDomains` in user settings blocks it for sandboxed commands, while a domain that developer adds to `allowedDomains` is ignored.